An orchestra's sheet-music library is adding program notes written by Claude, and its operations engineer wants a short runbook entry that prepares an AWS account and then confirms the result.

Claude Platform on AWS, which Anthropic operates and customers reach through their AWS account, needs outbound web identity federation. This STS capability lets the gateway mint the JWT that it forwards to Anthropic. Two AWS CLI commands cover the runbook entry:

```bash
aws iam enable-outbound-web-identity-federation
aws iam get-outbound-web-identity-federation-info
```

The first command turns the setting on and is run once for each AWS account. The second verifies the setting and retrieves the account's issuer URL. The runbook should note one response that looks like a failure but isn't: when the first command answers `[ERROR] (FeatureEnabled) ... already enabled`, the setting is already on and the engineer can move on.